**client.beta.memory_stores.create**

`client.beta.memory_stores.create` is the Anthropic Python SDK method that creates a memory store for Claude Managed Agents, a named container for text files that persists across sessions. It takes a `name` and a `description` and returns an object whose `id` begins with `memstore_`. Memory stores are in public beta.

```python
from anthropic import Anthropic

client = Anthropic()
store = client.beta.memory_stores.create(
    name="Shopper Preferences",
    description=(
        "Personal shopping preferences for a single customer: "
        "sizes, style, budget, favorite brands, and materials to avoid."
    ),
)
print(store.id)  # memstore_01...
```